# Code review: a setup script for Claude Desktop on Linux

A teammate submitted this script for installing the Claude desktop app (Linux support is in beta) on Debian 12. The `.deb` package was already downloaded to `~/Downloads`, and the author wants Anthropic's apt repository left unregistered.

```bash
cd ~
sudo apt install ./claude-desktop_*.deb
echo 'CLAUDE_DESKTOP_ADD_REPO="false"' | sudo tee /etc/default/claude-desktop
sudo claude-desktop
# The app will update itself from here on.
```

**Lines 1 and 2: wrong directory.** The pattern is matched in the current directory, and the file isn't in `~`. Apt will report `E: Unsupported file ./claude-desktop_*.deb given on commandline`. Run the install where the file is, after confirming that the download completed. Opening the file in an installer such as GNOME Software also works.

**Line 3: wrong order.** To keep the package from registering the repository, `/etc/default/claude-desktop` has to contain `CLAUDE_DESKTOP_ADD_REPO="false"` before installation.

**Line 4: launching as root.** The app exits with "Running as root without `--no-sandbox` is not supported". Start it while logged in as a regular user.

**Line 5: incorrect comment.** Claude Desktop doesn't update itself on Linux. With the repository registered, new versions come through `sudo apt update && sudo apt upgrade` or the distribution's graphical updater. This script opts out of the repository, so apt won't deliver them. Updating means downloading the `.deb` again and reinstalling, or registering the repository later.

Revised version, run by a regular user:

```bash
echo 'CLAUDE_DESKTOP_ADD_REPO="false"' | sudo tee /etc/default/claude-desktop
cd ~/Downloads
sudo apt install ./claude-desktop_*.deb
claude-desktop
# To update: download the .deb again and reinstall.
```